Per-message effort is a form of the effort setting on the Claude Messages API that keeps the prompt cache when effort changes. It differs from top-level effort, where a mid-conversation change can invalidate all or part of the cache. The benefit is conditional: it applies only on the models and `thinking` settings that accept the per-message form.